Systematic reviews, meta-analyses, citation counts and open access papers from PubMed and Europe PMC can be searched with a free Claude marketplace plugin that also reaches ClinicalTrials.gov clinical trials, including phase 3 trials. CDC data is part of its public health research as well. The plugin offering this clinical and literature coverage is Arca Life Sciences, whose marketplace title is Arca FDA, Trials & PubMed.